Twenty-five times the load, reached within two quarters, is the assumption engineering teams are advised to make about their architecture. The choice between building in-house and buying from a vendor does not alter the recommendation. It comes from Sachin Malhotra, who saw CI jobs at Anthropic grow by that factor in a six-month period, and who published it on September 14, 2026 in his article about scaling Anthropic's test impact analysis (test selection) service.